To test what happens when a client walks away, the developer of a grant-writing assistant for nonprofits ends a client's link and replays a few requests with the old credentials. The test expects one fixed status code and fails at random.

The expectation is the flaw. The assistant uses linked billing, in beta on the Claude API, where a connection is the record that ties a customer's Claude organization to one of the app's user profiles. Once that connection ends, any request with its access token can return either a 401 `authentication_error` or a 403 `user_profile_billing_not_authorized`. The two come in no fixed order, so a 401 can follow a 403 or precede it.

The test and the production handler should accept both as possible results of an ended connection. A 401 alone doesn't establish it, since expired or replaced tokens produce the same error.